**Using an existing Anthropic commitment for Claude usage in a partner platform**

An existing Anthropic commitment can cover Claude usage in a partner's app-building platform, and paying as you go is the alternative. Not every credit qualifies, since some can't be used, and any subscription the partner charges is billed separately from the Claude usage. These terms apply to linked billing, a beta feature for customers whose Claude Platform organization Anthropic bills directly, as described in the Claude Marketplace listing for Major.